A link to the Verification Portal is what you can send an end customer who wants to use an Anthropic program through your platform. The Cyber Verification Program is one example of such a program. End customers are the customers who use Claude through your product or platform, and sending this link is one of the paths associated with user profiles on the Claude API.